A market-research agent on Claude Opus 4.7 searches, reads and thinks through many tool calls. Its developer wrote a counter that kills the run once spending passes a threshold, which often leaves the customer with half a report.

Task budgets address this by telling the model how much room it has. Launched in beta on Claude Opus 4.7 on April 16, 2026, a task budget is a token allowance for a full agentic loop, counting thinking, tool calls, tool results and output. Claude Opus 4.7 sees a running countdown and uses it to prioritize its work and finish gracefully as the tokens are consumed. The budget is advisory, meaning it guides the model's pacing.

To use the feature, include this beta header in the requests:

```
task-budgets-2026-03-13
```